The repository named claude-quickstarts, found on GitHub at https://github.com/anthropics/claude-quickstarts, is the home of Anthropic's Claude Quickstarts. Each Quickstart is an application that was built with the Claude API and that can be deployed. Among the Claude Platform learning resources, Quickstarts is the one made of deployable applications, while the Claude Cookbook is the place for replicable code samples and Courses is the place for lessons.